Joel Hawks, SVP of AI, Automation, and Data at MVB Bank, began the bank's AI effort by rebuilding its cloud and data infrastructure. The reasoning, as Anthropic's case study on MVB Bank presents it, was that AI is only as reliable as the data behind it. Clean, monitored data lets the bank catch errors early and add automation without adding risk.